**Worked example: four ways an option can fall short in trade-study-report**

Suppose an engineer asks the trade-study-report skill in Claude for Manufacturing to rank five bracket designs, A through E, taken from a variant manifest that the `design-space-explore` skill produced. The designs are hypothetical, and the handling follows the skill's rules.

**The matrix.** The criteria are weighted 40, 35 and 25. Step 1 of the skill checks that weights sum to 100, and these do. It also checks that every option is scored against every criterion.

**Design B has no cost score.** The skill reports the gap. An unscored cell is a finding, so B gets neither a zero nor a guessed value.

**Designs C and D were never evaluated.** C carries `status: regeneration_failed` and D carries `status: skipped`. Both are listed as unevaluated options and excluded from the ranking, and the report states that they were excluded. Neither receives a score, and neither vanishes from the list.

**Design E violates a hard constraint.** The skill checks compliance apart from scoring, and a violation disqualifies. E is not simply marked down so that it lands at the bottom of the ranking.

**The manifest raises two more flags.** Its `requested_not_driving` is non-empty, which means part of the design space the engineer requested was never explored. It also shows `variant_count_confirmed: false`, meaning the set of variants was not confirmed with the engineer before generation. Both signals surface at Step 1, ahead of any scoring, together with the status of C and D.

The four shortfalls end up as three different outcomes: a reported gap for B, stated exclusion as unevaluated for C and D, and disqualification for E.